At the end of setup, a user of Anthropic's productivity plugin learns how many items are in `TASKS.md`, the task list, and how many people, terms and projects Claude now holds in memory. The same summary notes that the dashboard can be opened in the browser. Headed "Productivity system ready," this message is the last step, "Report Results," of the plugin's `start` skill.